The Claude connector observability dashboard is a view provided for connectors that have been published in Claude's directory. It shows how a published connector is performing across Claude product surfaces. Connector owners can use it to monitor, debug and improve their connectors, which are built on the Model Context Protocol (MCP). Anthropic introduced the dashboard in public beta on June 8, 2026.